Speech whose rhythm, stress and intonation fail to flow between sentences is the drawback of one technique in the Claude Cookbook's ElevenLabs voice assistant notebook. The ElevenLabs text-to-speech model treats each sentence as a standalone utterance, unaware of what follows. The technique exists to reduce latency. While `claude-haiku-5-5` streams through the Anthropic Python SDK, the code buffers `stream.text_stream`, splits where this pattern matches, and immediately sends finished sentences for synthesis:

```python
sentence_pattern = re.compile(r"[.!?]+")
```

The notebook titles this approach "Streaming Claude Directly to TTS (Sentence-by-Sentence)".